Scanning for revenue risks, cost leaks, and failing initiatives is work monday.com mapped to its Org Health Agent. Spotting growth opportunities and generating action plans go to the Strategy Consultant Agent, while booking meetings, preparing briefings, turning decisions into tracked tasks, and monitoring priorities sit with the Operator Agent. Together, as claude.com listed them in August 2026, these three AI agents form monday.com's executive office use case, "Chief of Staff as a Service."